**One status, several causes: 400 Bad Request in the Compliance API**

A 400 from the Claude Compliance API does not signal broken syntax. The request was syntactically valid, and the server declined it because of a parameter, a header, or the organization's setup. An unchanged resend is the wrong response in every case.

**A rejected parameter or header.** The message names the cause. The caller corrects it and resends.

**The API is off.** An `invalid_request_error` reading "Compliance API is not enabled for this organization" shows that the key is valid, while the Compliance API is not enabled for the key's organization or parent organization. All endpoints answer this way until the API is enabled, and again if an administrator switches it off. Enabling it and resending is the fix. One exception applies: a linked Claude Console organization with Enterprise Frontier Safeguards keeps certain endpoints working while its parent's Compliance API is off.

**The key is too broad.** An `invalid_request_error` with the code `api_key_not_restricted_to_organization` in `error.details.error_code` arises in that same kind of linked organization. The key was created there before the Compliance API turned on for that organization alone, and it can cover every organization under the parent. A new Console Admin API key created in the organization is restricted to it, and the request is resent with that key.

**A transcript page is too large.** The code `transcript_page_read_limit_exceeded` can come from the local session messages endpoint, which concerns sessions that run on users' machines, as opposed to remote sessions, which run in the cloud. A page of a very large session can trigger it even when every parameter is valid. The same request should not be sent again.